**Many hooks on one event now take turns**

Over a year, Hannah's platform team has attached about twenty prompt and agent hooks to the same Claude Code event, each doing its own review. Hooks are actions that run when a given event occurs. After an upgrade, she notices that some of them start later than the others and suspects a broken configuration.

The configuration is fine. Claude Code 2.1.302 (October 16, 2026) limited prompt and agent hooks so that at most 12 of one event run at a time. The rest wait their turn. With twenty on a single event, 12 can be running while the remaining eight are queued.

The limit was stated for prompt hooks and agent hooks, and it counts the hooks of one event. Hannah should expect the staggered start whenever an event has more than 12 of them.